**When `/model` doesn't get a Claude Code subscriber working again**

A developer on a subscription plan may switch models with `/model` after being blocked and find that Claude Code still refuses to continue. This happens when the exhausted allowance is a seat-based usage window that every model draws from, so no model has capacity left. The reset time appears in the message on screen. Claude Code reports this situation as "You've hit your session limit" or "You've hit your weekly limit".